**How to send the second request after a tool search (Claude API)**

The tool search tool is a server-side tool in the Claude API that lets Claude search your tool catalog and load only the definitions it needs. Tools marked `defer_loading: true` stay out of the context window until a search discovers them. Once Claude has searched and then called a discovered tool, build the follow-up request in four steps.

1. **Copy the assistant turn back unchanged.** Keep every block, including `server_tool_use` (Claude's call to the search tool) and `tool_search_tool_result` (what the search found).
2. **Run the discovered tool.** Its call appears as an ordinary `tool_use` block. Put your `tool_result` for that call in a user message.
3. **Leave the search call unanswered.** The `server_tool_use` block has an ID of the form `srvtoolu_...`. The search already ran on Anthropic's servers, and the API rejects a request that contains a `tool_result` for that ID.
4. **Send the same `tools` array.** It must again hold the search tool and every deferred definition.

The search results contain `tool_reference` objects, each pointing to a discovered tool by name:

```json
{ "type": "tool_reference", "tool_name": "get_weather" }
```

The API expands these references wherever they occur in the conversation history. If Claude found `get_weather` in the first turn, it can call that tool several turns later with no new search.

Some searches find nothing. The result is then a normal `tool_search_tool_search_result` whose `tool_references` array is empty. This isn't an error, so keep the block in the history like any other search result.